Running against a custom reference means supplying two files: the genome in FASTA format and its annotation. They are passed with `--fasta` and `--gtf` respectively. A STAR index built in advance can be added through `--star_index`, but doing so is not required, because a missing index gets built during the run. This is how nf-core/rnaseq 3.22.2 handles custom references, as the nextflow-development skill in Anthropic's Bio-Research plugin documents it. Without the optional index, the two flags are:

```bash
--fasta /path/to/genome.fa \
--gtf /path/to/annotation.gtf
```